Sessions from the Claude Code CLI (command-line interface) can be brought into the session list of Claude Desktop's Code tab, provided they are found on that computer. This import became possible on 2026-07-09 with v1.20186.0, which offered it as a Troubleshooting option.